**Responsibility matrix for a code-change team on Claude Managed Agents**

The table covers a multiagent session in Claude Managed Agents (beta), where a lead agent delegates to specialists that run in context-isolated threads.

| | Engineering lead | Concurrency reviewer | Test writer |
|---|---|---|---|
| Receives | The change to make | Changed file paths, invariants that must hold | Module path, behavior to pin down, test command |
| Edits | The code, before delegating and again when fixing | Nothing | Test files only |
| Returns | The final summary | Findings, or a plain statement that there are none | Pass/fail, relevant output, paths of added files |

**Notes on the reviewer column.** "Nothing" is enforced by configuration. In the Python SDK, the reviewer's toolset is disabled by default and three tools are enabled individually:

```python
{"type": "agent_toolset_20260401",
 "default_config": {"enabled": False, "permission_policy": {"type": "auto"}},
 "configs": [{"name": n, "enabled": True} for n in ("read", "glob", "grep")]}
```

Its `system` prompt limits it to the files named in the task and shapes each finding as file:line, the triggering interleaving and a suggested fix.

**Notes on the test writer column.** "Test files only" is an instruction in the `system` prompt, because this agent keeps its write and run tools. If the code under test looks wrong, the prompt tells it to report the problem and leave the code unchanged.

**Notes on the lead column.** The lead's prompt sets the order: make the change, run three reviewers and the test writer in parallel, merge and de-duplicate the findings, check each one against the code before acting on it, fix, and have the test writer run again. Design decisions remain with the lead throughout. Each specialist's brief must be self-contained, since subagents see none of the lead's conversation.